To block the claude.ai Slack connector in Claude Code by the name it's listed under, add `{ "serverName": "claude.ai Slack" }` to the MCP denylist. The dot and the inner space are valid there, since the value only has to be non-empty and free of whitespace at its start and end. Matching is exact against a display name that can change, which rules this out as a security control. This looser `serverName` validation applies in `deniedMcpServers`; the allowlist is stricter.